**Walkthrough: registering a command-line tool for Sign in with Claude**

Priya maintains a CLI tool that runs on her users' machines, with no server behind it. She wants people to sign in with their Claude accounts, which is a beta feature whose endpoints, parameters, and behavior can still change.

She starts in a Claude Console organization where she holds the Admin role. It is on the first-party Claude API (`api.anthropic.com`), as the feature requires. Her claude.ai organization couldn't host the app.

A desktop, mobile, or CLI app without a back end is a public client, a type that sends no credential. On the OAuth apps page, Priya clicks **Create** and fills in four fields:

| Field | What she enters |
|---|---|
| **App name** | The tool's name, which users see when they approve a sign-in |
| **What the app can do** | Only **Sign in with Claude for individuals** |
| **Authentication mode** | Public client |
| **Redirect URI** | The address in her product that the browser returns to after sign-in |

Next she selects the checkbox that accepts the Linked Identity Terms, the terms for signing in with Claude, on behalf of her organization. A public client finishes the form with **Create**. Had she chosen a confidential client, she would have clicked **Continue** and then **Skip for now**.

The new app's page shows the client ID, a public value, and she copies it. On the **Appearance** tab she adds the tool's homepage, clicks **Save changes**, and then uploads the logo.

Because her tool sends no credential, there is no client authentication to set up, and she moves on to writing the sign-in code.